**Q: I need to track two things with the Claude Compliance API: whether code execution gets network access, and which domains it's allowed. Is that one event or two?**

They are two separate update types, both found in the `updates` array of a `ClaudeOrganizationSettingsUpdated` activity returned by `GET /v1/compliance/activities`. The `code_execution_network_egress_enabled` update records a change to the organization's code execution network access setting, with boolean or null values. The `code_execution_domain_allowlist_changed` update records a change to the code execution domain allowlist, and its `current_value` and `previous_value` are arrays of strings or null:

```json
{
  "type": "code_execution_domain_allowlist_changed",
  "current_value": ["example.com", "example.org"],
  "previous_value": ["example.com"]
}
```

Parse the first type as a toggle and the second as a list.